The `ncr-writeup` skill in Anthropic's Claude for Manufacturing plugin asks that a nonconformance report (NCR) state the observed condition as a measurement wherever that is possible. Its illustrative example contrasts two ways of recording the same finding: write "Hole diameter 0.512 in," not "hole too big." This guidance applies to the first of the report's four questions, what was found.